Guests at a ski resort rent gear through an agent that makes several tool calls in a row. When a stream breaks, the developer's retry restarts from the first message, and the same pair of skis gets reserved twice.

The streaming tool runner in the Claude TypeScript SDK (beta, `client.beta.messages.toolRunner`) keeps the conversation so far in `runner.params`. The failed turn was never appended, so a fresh runner built from those params re-issues only that turn, and completed tool calls are not re-run. The pattern wraps the `for await` loop, rethrows API errors, and limits consecutive failures:

```typescript
for (let attempt = 0; ; attempt++) {
  try {
    for await (const messageStream of runner) {
      const message = await messageStream.finalMessage();
      attempt = 0; // turn completed; check message.stop_reason here
    }
    break;
  } catch (err) {
    if (err instanceof Anthropic.APIError || attempt >= 2) throw err;
    runner = client.beta.messages.toolRunner({ ...runner.params });
  }
}
```

`runner` is declared with `let` and created with `stream: true`. The retry covers unparseable tool JSON and connections dropped mid-stream, neither of which is an `APIError`.